**In Cowork on my laptop, the file I want in an artifact shows up in my project folder, yet it's treated as unverified. What could cause that?**

In a Cowork session running on your machine in the Claude Desktop app, Claude Code tries to confirm that a local file named for an artifact is a regular file inside the session's connected folders. Causes of a failed confirmation include a path outside those folders, a path that passes through a symbolic link, and a path spelled in a way that can name a different file than it appears to.

A file that seems to sit in your folder can therefore still fail if it is reached through a symlink. In a session that can't show an approval card, Claude Code refuses to read such a file.